**You lost the refresh token, but the unlink step still applies**

Misplacing a customer's refresh token does not turn their connection into one without a refresh token. In Linked billing (Claude Platform OAuth, beta), relinking such an active connection takes two moves in order: end it by unlinking the customer, then send the customer through approval again. To tell whether a connection falls under this rule, look at what the customer approved. A connection has a refresh token when the approval included `offline_access`.